**Claude subscription plans and Claude Code login**

Claude Pro, Max and Ultra are subscriptions whose holders log in to Claude Code with their claude.ai account. Claude for Teams and Claude for Enterprise also use a claude.ai account for Claude Code login, but a specific one: the account that the team admin invited the member to. In each case the credential is a claude.ai login.